Which three sessions were skipped when the risk detection page reads **Last checked 6 of 9 sessions**? The console of a self-hosted Claude Managed Agents server gives the number and nothing more about them. Their identities are in the server log, on the lines that contain `call failed`, `no usable reply`, `session not reviewed`, or `session left out`.